**`claude-sonnet-5-5` as an advisor: accepted and refused**

`claude-sonnet-5-5` may be set as the advisor tool's `model` (Claude API, beta) for eight executors, the executor being the request's top-level `model`.

- Accepted by `claude-haiku-4-5`, `claude-sonnet-4-6`, `claude-sonnet-5`, `claude-haiku-5-5`, `claude-opus-4-6`, `claude-opus-4-7`, `claude-opus-4-8` and `claude-sonnet-5-5`.
- Refused by `claude-sonnet-5-6`, `claude-opus-5-6`, `claude-opus-5-5`, `claude-opus-5` and the Fable and Mythos models.

A refused combination counts as an invalid pairing, and the API returns `400 invalid_request_error` for it.